Relying on a distro's OpenSSL configuration leaves it uncertain which extensions a self-signed CA ends up with. For an MCP tunnel provisioned without programmatic access (research preview on Claude Platform), the CA has to meet the certificate requirements, so spell out three extensions: critical basic constraints with `CA:TRUE`, critical key usage for certificate and CRL signing, and a hashed subject key identifier. On the `openssl req -x509` command line, independent of `openssl.cnf`, they are `-addext "basicConstraints=critical,CA:TRUE"`, `-addext "keyUsage=critical,keyCertSign,cRLSign"` and `-addext "subjectKeyIdentifier=hash"`.